**Two sides of linking a cloud account to Anthropic**

A linked cloud account is an AWS account, Google Cloud project or Azure subscription that has been connected to an Anthropic organization. The work is divided between two places. One person works in Anthropic's Verification Portal at portal.anthropic.com, and an admin of the cloud account runs a short setup inside the cloud. Once the link exists, the customer can't undo it without Anthropic.

Each side has its own permission requirement. On the Anthropic side, the person linking needs the Admin role in the Claude Console, or Owner or Primary Owner on a Claude Team or Claude Enterprise plan. Holding that role in one organization may not be enough, because it's required in every organization that is linked to theirs in the portal. On the cloud side, the admin is an AWS account admin, a Google Cloud project owner or, for Azure, a directory admin and subscription owner.

The setup grants Anthropic verification access, which takes a different form in each cloud:

| Cloud | Access that Anthropic receives |
|---|---|
| AWS | A role called `AnthropicVerification`, permitted only to read its own definition |
| Google Cloud | Read-only access to the project's basic details and IAM policy |
| Microsoft Azure | The Reader role on the subscription, which can view resources, settings and some data such as logs |

Verification looks for precisely the setup that the portal displays, so the admin runs it without changes. When it finishes, the person in the portal clicks **I've granted access**. The portal saves the attempt from that moment, and the saved attempt exists only in the browser that was used.